In a text adventure game, Claude narrates. When the player enters a quiet village chapter, the developer inserts a system instruction describing the new scene, and at the same point wants Claude to spend less effort on the narration.

Per-message effort, in beta on the Claude API for select models such as Claude Sonnet 5.6, covers the second part. It uses an effort-only message, sent with the `mid-conversation-output-config-2026-07-01` beta header:

```python
{"role": "system", "content": [], "output_config": {"effort": "low"}}
```

The game would put this message beside a `system` message that has content, namely the scene description. In that arrangement, both messages must follow the placement rules for mid-conversation system messages. The empty effort message gets no exemption once it has such a neighbor, so the developer checks the position of the pair against those rules.